Essay mode of the `/law-student:bar-prep-questions` skill, in Anthropic's claude-for-legal law-student plugin, generates a practice essay prompt in the format of the student's own exam and jurisdiction. Students in traditional UBE states get MEE format. Those in jurisdictions using the NextGen Bar Exam get the NextGen integrated performance task / short-answer format, following the NCBE's current released samples. For a state-specific exam, such as California's or Louisiana's, the prompt uses that state's essay format.